A staff engineer at an education nonprofit wrote down her team's coding rules two years ago. Volunteers follow them unevenly, and the coding agents the team recently adopted add another author whose output someone has to check by hand. She wants the rules applied the same way to everyone.

CodeRabbit, a code review platform powered by Claude and listed in the Claude Marketplace, offers two features for setting consistent quality standards: custom pre-merge checks, which apply before a change is merged, and code guidelines. Together they enforce a team's bar automatically. The enforcement covers both human-written and agent-written code, so a volunteer's pull request and an agent's pull request face the same standard. Because the checks are custom, the bar being enforced is the nonprofit team's own.